**Q: A colleague said I should use a "mid-conversation system message" when our tutoring app flips from lesson mode to quiz mode. What is that, exactly?**

It is an entry shaped like `{"role": "system", "content": "..."}` that you append to the `messages[]` array of a Claude API request. It carries an operator instruction, meaning one from your application, that arrives after the conversation has started: a mode switch like yours, updated context, or dynamically injected state.

```json
{"role": "system", "content": "Quiz mode is now on - ask one question at a time."}
```

Use it instead of editing the top-level `system` field, which would invalidate the prompt cache for the whole history. Support depends on model and platform: Claude Opus 5.5 and Claude Haiku 5.5 are among the supported models, while Claude Sonnet 5 is not.